Whether a Code Review pull request review or an `/ultrareview` runs can depend on who turned workflows off. After Claude Code 2.1.285 (September 29, 2026), the reviews go ahead unless the reviewing machine's own administrator applied the restriction via MDM or the managed-settings file. The setting whose origin decides this is `disableWorkflows`.